Small bugs have vanished from the review comments at a weather-data company. Its merge-request bot moved to Claude Sonnet 5 and still catches crashes, yet an off-by-one error in a log counter passed without remark. The system prompt, written long ago to calm a noisy reviewer, contains this line:

```text
Be conservative. Only report high-severity issues.
```

That line is the likely cause. Claude Sonnet 5 might obey review instructions like "only report high-severity issues," "be conservative," or "don't nitpick" more faithfully than earlier models did. It might examine the code with equal thoroughness, spot the bug, decide that it falls under the bar the prompt set, and leave it out. The investigation is as deep as before, but fewer investigations turn into reported findings, particularly for lower-severity bugs. To see those bugs again, the team should either ask for every finding or spell out a concrete reporting threshold.